Priya maintains a Claude Code mod whose background job watches a build log and asks Claude to look at failures. When she presses Esc to stop a running turn, the waiting request disappears and never runs.

A mod is a plugin whose hooks call the mods API through `$`. When the user stops a running turn, Claude Code drops what the mod still has queued. A queued prompt from `$.prompt.submit` resolves with `{ drop: 'the prompt was removed from the queue before it ran' }`. A queued command from `$.command.run` rejects instead, with an error whose message includes `the command was removed from the queue before it ran`.

Nothing repeats either call for her. Priya's mod should keep the arguments when a result or error contains `was removed from the queue before it ran`, then make the call again from a `turn.complete` hook. Calls stay refused until the user's next input.